**Any way look-alike domains could get around web tool domain filters?**

I'm reviewing the `allowed_domains` and `blocked_domains` lists we pass to Claude API web search and web fetch. Many entries were pasted in from elsewhere. What should I look for?

**Answer:** Look for non-ASCII characters. Unicode in domain names can bypass the filters through a homograph attack, in which a character from another alphabet stands in for a familiar letter. A name that swaps the first letter of `amazon.com` for its Cyrillic look-alike appears identical on screen, yet it is a different domain.

Use ASCII-only domain names in both allow and block lists, and audit the entries you already have. Since the spellings look the same, check the actual characters instead of reading the list by eye.